Kenji's Python data pipeline has a bug. He pastes his function and a snippet of the library's documentation into one prompt for Claude. Both pieces look like code, so it is unclear which is the broken program and which is the reference.

XML tags, named markers around each piece of content, resolve the ambiguity. Kenji puts his program inside `<my_code>` tags and the documentation inside `<docs>` tags. Claude can then easily distinguish the code that needs debugging from the documentation that should guide the debugging:

```
<my_code>
from datavortex import Pipeline, DataSource

def process_data(input_file, output_file):
    pipeline = Pipeline()
    source = DataSource.from_csv(input_file)
</my_code>

<docs>
# Creating a data source from data vortex
csv_source = DataSource.from_csv("data.csv")
</docs>
```